# Troubleshooting: chat history looks empty after a connection change in Claude for M365

**Symptom.** After a change to how Claude's Office add-in connects to its model provider, earlier conversations are no longer listed in chat history.

**Cause 1: you signed in with different details.** Logging out does not delete conversations in Excel, PowerPoint or Word. They drop out of view when the next sign-in uses a different gateway URL, Foundry resource, Google Cloud project or AWS account.
*Fix:* sign in with the earlier details again and they return.

**Cause 2: IT added or removed a gateway.** Placing a gateway in front of Microsoft Foundry or Vertex AI, or taking one away, hides Excel, PowerPoint and Word conversations in the same way.

**Cause 3: a bootstrap endpoint delivered a new LLM gateway URL.** A bootstrap endpoint lets IT deliver connection settings per user. Without a log-out, it can change the token or URL of an LLM gateway connection, or the API key of a Foundry connection to the same resource. A URL change made this way deletes nothing, but conversations in every app, Outlook included, stay out of chat history until the URL changes back.

**Cause 4: you logged out and the missing items are from Outlook.** Logging out deletes saved Claude for Outlook conversations, and they can't be recovered.

**Hidden conversations can still be lost.** Each app keeps 50 conversations. In causes 1 through 3, the ones you can't see still occupy places among those 50, so saving new conversations deletes the oldest.